**Stopped installs and shared hosts in a tunnel CA check**

Imagine a Claude Enterprise MCP tunnel with two Docker Compose installs on one machine, one of them stopped, and a Helm install on a cluster. After the setup token is revoked, all three count in the check of the tunnel's certificate authorities. Each Compose install is handled from its own deployment directory, and the Helm install by its own name and cluster context. An added host shares its first host's CA, and a forward proxy's CA shouldn't be looked for under **Certificates**. The step that collects these values is printing the CA fingerprint.